# Plan review: a Linear triage agent on Claude Managed Agents

A teammate submitted this setup plan for an agent that triages Linear issues on Claude Managed Agents, the hosted offering in which Anthropic runs the agent loop.

> 1. Collect the Linear API token.
> 2. Create an environment that contains the system prompt and the model choice.
> 3. Create a new environment for every future agent.
> 4. Run it.

**Comment on step 1.** The token is being gathered too early. Credentials bind when a session (one run of the agent) is set up through `sessions.create()`, so nothing in the agent or environment design depends on having the token in hand. Note now that the Linear MCP server implies a Linear API token, then collect it once at session setup, where a smoke test exercises it.

**Comment on step 2.** The system prompt and the model belong in the agent config, together with the tools and skills. That config is versioned and can be reused. The environment config describes something else: the sandbox that the agent runs in.

**Comment on step 3.** A separate environment per agent is unnecessary when the agents need the same sandbox, because one environment config is reusable across agents.

**Comment on the order.** The plan has no step that states the job. Setup has four steps, and the Console quickstart follows the same arc. A revised plan:

> 1. Describe the task: what the agent does and what starts it.
> 2. Configure the agent: tools, skills, model, system prompt. Flag the Linear token.
> 3. Configure the environment, reusing an existing one if it fits.
> 4. Start a session: collect the token, bind it, smoke-test it.